For a weekly or monthly write-up of TikTok Ads performance, or one covering any two periods, an advertiser needs cost, conversions, cost per result and return set beside both the target and the previous period. An account of what moved and why goes with those figures. A plain recap of this kind is the listed output of tiktok-results-recap, a skill in the Claude marketplace plugin TikTok Ads Skills by PaidSync.ai.